When a Zoom Meeting SDK integration fails on Android, the problem can be sorted into one of four groups. It may be an error during initialization, a mismatch in auth or signature, a mismatch in the parameters used to join or start a meeting, or a mismatch in device or media state. The partner-built Zoom plugin for Claude, in the GitHub repository anthropics/knowledge-work-plugins, calls these four groups failure domains in its Android Lifecycle Workflow.